**What goes back to Claude after a desktop action**

Only two kinds of content can travel back in reply to a call from Claude's computer use toolset, `computer_toolset_20260801`: `text` and `image`. The reply also has to repeat a label found on the incoming `tool_use` block. Whether the member tool was `type`, `zoom` or any other of the 17, each answering `tool_result` includes that same label, which result-building code written for an earlier tool version has to start adding:

```json
"toolset_name": "computer"
```